**Conversation endings that need a resumption token**

Look at the last item in `messages`. If it is an incomplete `thinking` block, a server tool call or a server tool result, a request that enables Resumable Messages, a Claude Platform beta, fails without its token. The same happens on a message thread when a continue request from a paused response has empty `messages` and no token. Supplying the token solves it. Lacking one, use the steps for continuing without a token. The 400 error code is `resumption_token_required`.